Marisol repairs bicycles and keeps a Claude Code session open on the shop laptop while she tinkers with her booking site. She wants to send that session a note from a chat app on her phone and get an answer back in the same chat.

The Telegram plugin, `telegram@claude-plugins-official`, does this. It is one of Anthropic's channel plugins in the anthropics/claude-plugins-official repository, alongside Discord, fakechat and iMessage. It connects a Telegram bot to Claude Code through an MCP server, a program that logs into Telegram as the bot. When Marisol messages the bot, the server forwards her message to her Claude Code session. The server also gives Claude tools to reply in the chat, react to a message, or edit messages, so the answer can come back through Telegram.